A game studio is writing workers that each examine one folder of level scripts, and the developer needs the request that a worker repeats on every turn.

Claude's Python orchestration-mode example, which fans a task out to parallel subagents (small nested agent loops), makes each turn a streamed request with the `anthropic` SDK. It collects the finished message and adds the assistant content to the history:

```python
with client.messages.stream(
    model=model,
    max_tokens=64000,
    system=subagent_system,
    output_config={"effort": EFFORT},
    tools=[BASH_TOOL, REPORT_TOOL],
    messages=messages,
    timeout=REQUEST_TIMEOUT_SECONDS,
) as stream:
    response = stream.get_final_message()
messages.append({"role": "assistant", "content": response.content})
```

Here `subagent_system` is the worker's system prompt, `EFFORT` is `"xhigh"`, and the timeout is 600 seconds. `BASH_TOOL` is the `bash_20250124` tool, and `REPORT_TOOL` defines the custom `report_findings` tool. The example's `MODEL` constant is `claude-opus-5-6`. The append happens before the loop inspects `stop_reason`, so the history includes the assistant turn whichever branch follows.